Many earlier tools promised to ease the work of scientists, bioinformaticians and regulatory specialists and ended up adding to their burden. That record gives these professionals a legitimate reason to doubt AI, and leaders earn their respect by naming the difficult parts early and not promising too much. This is the position that Anthropic takes on scientific skepticism in its Enterprise AI Transformation Guide for Life Sciences.